Out-of-order transcript entries from `load()` can appear when multiple instances write to S3 with clock skew above 1 second. The cause, in the Claude Agent SDK for Python's reference code, is that part files (the JSONL objects created by each `append()`) are ordered by the wall clock on the client side. Synchronizing clocks with NTP is one fix, and restricting each session to one writer is the other. The adapter with this caveat is the S3 reference implementation, `S3SessionStore`.